After removing the applicants who couldn't work the shift, print shop owner Hyun-woo still has eight people for a press operator job. All of them clear the basics, and he needs to know what kinds of things should put them in order.

The hiring-screener skill in Anthropic's Small Business plugin ranks candidates on should-have criteria, the middle tier of its rubric (the list of things the job actually requires). Should-haves are the real differentiators, and they are weighted and scored. The skill's rubric reference gives four examples: years doing comparable work, specific systems or equipment, scale handled, and supervisory experience where the role includes it. Hyun-woo could list time spent on comparable presses, the particular equipment in his shop, and the size of jobs handled. Supervisory experience belongs on his list only if the operator role includes supervising.